A chemistry teacher turned developer has built a Claude API tool that balances equations, along with 250 test problems and their answer key. He wonders whether the scoring code would even accept a perfect answer sheet.

The test for this is an oracle run, which checks the eval harness (the code around the model call) on known-good input. Before the first full pass, he sends the reference answers, or a variant that should score near 100%, through the whole pipeline, including the grader that turns each output into a score.

Because the input is known to be right, the result is easy to read. An oracle that does not pass means the harness or the grader is broken. In his case, a comparison that rejects his own answer key over formatting would show up here, before it could be mistaken for a weakness in the model.